**Q: I'm writing the code that refreshes a mounted repository's GitHub token in Claude Managed Agents. I can't find a setter for the resource's own ID on the params builder example. What goes in the params object, and where is that class?**

The class is `ResourceUpdateParams`, imported from `com.anthropic.models.beta.sessions.resources.ResourceUpdateParams` in the Anthropic Java SDK. On its builder you set `.sessionId(...)`, which names the session, and `.authorizationToken(...)`, which holds the new token. The repository resource's ID travels outside the builder, as argument one of `update`:

```java
var params = ResourceUpdateParams.builder()
    .sessionId(session.id())
    .authorizationToken("ghp_your_new_github_token")
    .build();

client.beta().sessions().resources().update(repoResourceId, params);
```

The call belongs to the beta namespace, `client.beta()`.